**Structured outputs are misbehaving in my app on Sonnet 5.6. Can Claude Code help me find the cause, or do I have to comb through every schema by hand?**

Try `/claude-api prompt-audit`, part of Claude Code's `/claude-api` skill. Claude Code 2.1.359 (January 5, 2027) improved it to find two sources of structured output problems on Opus 5.6 and Sonnet 5.6: schemas that cause trouble, and missing retries.

```
/claude-api prompt-audit
```

The same release updated the skill's structured outputs guidance, so that code for Opus 5.6 and Sonnet 5.6 retries when the output doesn't match the schema. Those two models are the ones the improvement named.